The VideoDB connector for Claude includes deletion tools as well as tools that create and search. Seven names in its marketplace tool list begin with `delete_`: `delete_audio`, `delete_collection`, `delete_image`, `delete_index`, `delete_scene_index`, `delete_understanding` and `delete_video`. Two of the seven concern indexes, `delete_index` and `delete_scene_index`.